**We're adding a language-practice partner to our tutoring product, and our scripted bot sounds stiff. What's Claude's style like?**

*Learners quit after three canned replies, so tone matters a lot to us.*

Engaging responses are characteristic of the current Claude models, such as Claude Sonnet 5.6 and Claude Opus 5.6, and that quality suits applications needing rich, human-like interactions. A practice partner that has to hold a learner's attention through a conversation falls into that category. Multilingual tasks are also among the strengths of current Claude models, which is relevant to language tutoring. One thing to plan for is length: if beginners need brief turns, use prompt engineering, meaning the deliberate wording of your instructions, to guide the model toward shorter replies.